The Clinical Trial Forecast style guide, in Anthropic's anthropics/life-sciences repository, gives Claude what it calls "a useful test" for allocating words in a report. The words spent on a model parameter should be roughly proportional to that parameter's swing in the tornado, meaning how far it moves the estimate. The guide also sets a floor: anything below about 2 percentage points of swing is a table row, not a section.